A Claude skill can pay off even for occasional work, if the setup normally means assembling multiple files, tools or requirements. Everything is packaged once and is available whenever the situation arises. A product launch skill follows a messaging framework, generates contracts from templates and creates tasks in a project tracker. A market analysis skill combines research frameworks, competitive benchmarks and regulatory context into evaluations. A board presentation skill pulls financial data, operational metrics and strategic updates into quarterly reviews.